Orange, a manga startup that localizes digital manga into English, maintained a 50-75% adoption rate of Claude-generated translations, according to Anthropic's case study. The case study also reports that Orange successfully translated complex elements with Claude, including onomatopoeia (words that imitate sounds) and specialized expressions. This enabled its translators to focus on the creative and nuanced aspects of localization.